Medicine and Health and life sciences are two Claude marketplace categories that name a subject area, and one literature search plugin is filed under both. The same plugin also sits in four more categories: Data, Research, Papers and articles, and Reference docs. That listing, with six categories in total, is PubMed, an MCP server plugin for searching biomedical literature and research articles.